**Q: Our agent on Amazon Bedrock connects to a few MCP servers. How do those show up when I read it with the Anthropic Terraform provider?**

They appear in `mcp_servers`, a read-only list on the `anthropic_beta_bedrock_agent` data source that names the MCP servers the Managed Agents agent connects to. Each entry is an `aws_agentcore_gateway` object with two String fields. The first, `gateway_arn`, is the ARN of the gateway. The second, `name`, is the unique name of that server, and it is the value that mcp_toolset configurations use to refer to it.